Aiko administers Claude Enterprise at a game studio. The tools team wants Claude Code now, but the rollout plan says that team must wait until the budget owner finishes a spending review. Her options seem to be breaking that rule or dropping the team from the plan.

A third option fits: "phased in behind a review." It applies when a constraint, which is the second half of the rollout objective, means a group must wait for a surface until a review clears. A surface is a place where members use Claude, and Claude Code is one.

For now, Aiko leaves Claude Code off the tools team's Custom role, so that group doesn't gain access. Once the review clears, she adds the grant and the team gets the surface then. The constraint stays intact while the group waits.